Control over Compliance API retention is split by data type. Anthropic controls Activity Feed records, which last 6 years, and by default it controls local session transcripts (sessions on users' machines) until the organization sets a custom period. The organization governs chat, file and project content, unless a user deletes it sooner, and it governs Claude Tag session transcripts. Other remote session transcripts (sessions in the cloud) are controlled by users by default, and the organization's retention policy also applies to sessions that Claude starts from a chat.